**A check to make before the first Claude Opus 5.6 call**

Has Anthropic or AWS confirmed that your account can use Claude Opus 5.6 with zero data retention? If not, on Amazon Bedrock the model runs only under a data retention mode that retains prompts and responses, such as `aws_review`. The requirement is 30 days of retention, with an exception for customers who qualify for zero data retention. It applies because Claude Opus 5.6 is among the Covered Models.